An analyst at a logistics company has finished the yearly write-up on how the firm is reducing waste, and his manager wants it to look suited to the topic. He is browsing the theme-factory skill in Anthropic's anthropics/skills GitHub repository and needs to know which theme is intended for this kind of document.

The file `skills/theme-factory/themes/forest-canopy.md` answers under the heading "Best Used For." It says that the Forest Canopy theme is best used for environmental presentations, sustainability reports, outdoor brands, wellness content and organic products. His document is a sustainability report, the second item on that list, so the theme's own file recommends it for his purpose. Forest Canopy is built on earth tones inspired by dense forest environments. A companion slide deck on the firm's environmental work would also fit, under environmental presentations.